To evaluate prompt tweaks, a cloud-misconfiguration scanner's QA engineer exports production conversations with Claude Mythos 5.2 and continues them under a separate, unlinked test account. The exported files contain the model's reasoning, so she expects the continued runs to build on it.

They won't. The reasoning sits in thinking blocks, and the API drops Claude Mythos 5.2 thinking blocks that another account produced. The replayed turns in the test account proceed without them, which makes the comparison with production uneven.

Each stored conversation should be replayed through the account that produced it, or through an account linked to that one. Recording the producing account beside every saved conversation lets the replay script choose correctly. Claude Fable 5.2's thinking blocks follow the same rule. Claude Mythos 5.2 itself is available only to organizations verified through Anthropic's verification programs, such as the Cyber Verification Program.